**Giving an agent read and write access to stored memories (Claude API, beta)**

For an agent on the Claude API to work with saved memories, the memories have to appear somewhere the agent can reach them. They show up as a mounted directory, which the agent is able to read and also to write. The directory's backing is a `memory_store`, a workspace-scoped, named container for agent memories, and the mount comes from attaching that store to the session through `resources[]`.